**Briefing: constraints to know before changing an Anthropic Workspace with Terraform**

The Anthropic Terraform provider's page for `anthropic_beta_workspace`, the workspace type with arguments still in beta, records several rules that limit what a change can do.

*Encryption keys stay attached.* The `external_key_id` field holds the ID of a Workspace's customer-managed encryption key (CMEK) configuration, and it is write-once. A Workspace cannot drop or swap a key after attachment. Teams that need new key material rotate the underlying key on their cloud KMS, which leaves `external_key_id` unchanged.

*A type edit is not a migration.* If a `resource` block has only its type changed from `anthropic_workspace` to `anthropic_beta_workspace`, the workspace is not moved. With `deletion_protection` on, the plan fails. Without it, the workspace is archived and another is created. The documented move pairs a `removed` block containing `lifecycle { destroy = false }` for the old address with an `import` block for the new address. On Terraform versions before 1.7, the equivalent is `terraform state rm` for the old address and `terraform import` for the new one.

*A user profile binds requests.* When a Workspace has a user profile attached, every inference request through that Workspace must name the profile. The `user_profile_id` attribute reports the profile's ID, or null when there is none.

*One tag prefix is off limits.* Workspace `tags` are user-defined string key-value pairs, and a key may not begin with `anthropic`.